**Q: When my MCP server removes an event type, I end the subscriptions with `Forbidden`, since clients aren't allowed to get that event anymore. That's the right code, isn't it?**

No. The MCP Events extension (SEP-3415, Final, created 2026-10-05) does not use `Forbidden` for a removed or incompatibly changed event type, because the principal (the identity the client is authorized as) has exactly the access it had before. What changed is the event type. Use `NotFound` with `data: {"kind": "event"}` for a removal, and `Unsupported` with `"reason": "schema_changed"` and the affected `feature` for an in-place schema change.

The choice drives client behavior. On these errors the client SDK fetches `events/list` again and resubscribes against the current descriptor, and it does not treat the termination as an authorization failure.